**Out-of-credits errors in Claude Code's persistent retry mode**

Hitting an organization's spend limit, or running out of credits, used to leave Claude Code waiting indefinitely for a reset when persistent retry mode was in use. As of version 2.1.239, released on August 21, 2026, those two errors caused an immediate failure instead of an open-ended wait. The mode affected by this change is the one tied to `CLAUDE_CODE_RETRY_WATCHDOG`.